**Our release manager wants a go-live plan for Claude Opus 5.6. We're on Claude Sonnet 5.6, so is a staging pass optional?**

No. Testing in a development environment before you switch production traffic is the final item on the Claude Opus 5.6 migration checklist for Messages API code, and it holds for every starting model, Claude Sonnet 5.6 included. A request that succeeds on your current model can return a 400 error on Claude Opus 5.6 if you change only the model ID, so run the migrated code somewhere safe first.

Your plan needs a second line if you call the model on the Claude API at high volume: move that heavy traffic to `claude-opus-5-6` gradually instead of in a single cutover.